`allowManagedDomainsOnly` and `allowManagedReadPathsOnly` are two Claude Code settings that were affected by a bug fixed in version 2.1.126. Both were ignored under one condition: when a higher-priority managed-settings source lacked a `sandbox` block. The Claude Code changelog labels the fix **Security**.